**A short trigger for a long prompt**

When someone types `/budget-impact` to an agent built with the Claude Agent SDK and a complete, previously written prompt takes its place, the agent has gained no new tool or ability. Only the wording of the request has changed, from shorthand to the full template. This user-facing shortcut mechanism is called a custom slash command, and it exists for the convenience of the people who send prompts.